**We call Claude Opus 4.8 through the Claude API and are adding Microsoft Foundry and Google Cloud. Do I need a different model string for each?**

For those platforms, one string covers everything. The model ID, meaning the identifier that selects the model, is:

```
claude-opus-4-8
```

That ID applies on the Claude API, Microsoft Foundry and Claude Platform on AWS. It also applies on Claude Models on Google Cloud, in both the Google managed and the Anthropic managed offerings.

Note that the version is written with a hyphen (`4-8`) and not a dot. Amazon Bedrock is the exception, since its IDs carry prefixes, so keep a separate configuration value if you later add Bedrock. Claude Platform on AWS is a distinct platform from Bedrock and uses the plain ID.